Samir created an agent on Amazon Bedrock without saying how hard the model should work. Reading the agent back in Terraform, he is surprised to find a level already filled in.

This is expected. The `anthropic_beta_bedrock_agent` data source in the Anthropic Terraform provider (public beta) retrieves a Managed Agents agent, and its read-only `model` attribute holds four things: `id`, the model that powers the agent, along with `effort`, `inference_geo` and `speed`.

The `effort` setting describes how hard Claude works on each inference call. It is one of `low`, `medium`, `high`, `xhigh` or `max`. It is always present, because when no level is supplied it is resolved to the per-model default at save time. The level that Samir sees is that default.

```hcl
output "effort" {
  value = data.anthropic_beta_bedrock_agent.mine.model.effort
}
```

Each of the five levels appears as a nested attribute under `model.effort`.